`sandbox.filesystem.allowManagedReadPathsOnly` is a Boolean Claude Code setting that only managed settings, the ones an organization deploys, can contain. Its default is `false`, which lets `allowRead` entries from other settings files merge in. Set to `true`, it makes Claude Code honor only the `allowRead` entries from managed settings. `denyRead` entries continue to merge from every settings scope the session loads.